Effort, set through `output_config.effort` on Claude API models that expose the parameter, is the lever for shortening Claude's reasoning. `max_tokens` is not a substitute, and neither is switching thinking off without checking first. Some current Claude models reject a disabled or budgeted `thinking` configuration with a 400 error, so the target model's thinking support must be confirmed before any change to `thinking`.